A counterparty's right to terminate may already be running once an acquisition closes, because a change of control clause can be triggered on the close date itself. Contracts in that position call for immediate contact with the counterparty. To keep them visible, Claude is instructed to display them apart from the other contracts and give them prominence. They form Tier 3 of the contract assignment tiers in integration-management, a post-closing skill in the corporate-legal plugin of Anthropic's claude-for-legal.